A group of people picked out by how they behave and by demographic conditions is a population that Claude can define from a natural-language request. The behavioral and demographic predicates that describe the group can draw on the consumer-data catalog of Faraday, the customer context platform. Faraday calls such a population a Cohort, and Claude creates it through the Faraday connector from the Claude marketplace.